Priya maintains a nightly job that asks an agent to summarize customer accounts. The agent answers in paragraphs, so she wrote a pile of regular expressions to pull out the health rating and the warning signs. Whenever the wording shifts a little, her parser breaks and the job fails.

Her agent runs on the Claude Agent SDK, which supports structured outputs. With this feature, the model returns JSON instead of free text, and that JSON is validated against a schema that the developer defines. A schema here is a description of the output's shape: which fields exist and what type each one holds. Priya describes the fields she needs once, hands the schema to the agent, and receives JSON that matches it. Her regular expressions have no more work to do.